`events.stream(&session.id)` in the Claude Rust SDK delivers only the events that come after it is opened. For a Claude Managed Agents (beta) session whose stream has dropped, a second call to it therefore says nothing about what happened while the client was disconnected. Those events have to be read from the session's history:

```rust
let events = client.beta().sessions().events();
let mut stream = events.stream(&session.id).await?; // later events only
let history = events.list(&session.id).auto_pager(); // includes the missed ones
```

Skip history events whose IDs you have already handled.